**`/login` after setting `billing_group_tag`**

Running `/login` in Claude Code signs a developer in again, which lets them pick up a newly set `billing_group_tag` on the Claude apps gateway. An admin sets that key in `gateway.yaml` to log spend by group (v2.1.327 or later on gateway replicas and developer machines):

```yaml
admin:
  billing_group_tag: team
```

If a developer signed in before the key was set, and their `spend.metered` audit events show neither a `billing_group` nor a `billing_group_ignored` field, have them run `/login`.